**Q: New to this API. How do I narrow connector usage to, say, two products for a single person? Can I stack conditions?**

You can. The Claude API's Get Connector Usage endpoint, `GET /v1/organizations/analytics/connectors`, takes `filter[]` entries written as `dimension:value`, such as `filter[]=rbac_group_id:{id}`. Repeating the parameter within one dimension means OR, and using it across dimensions means AND.

```
GET /v1/organizations/analytics/connectors?date=2026-06-01&filter[]=product:chat&filter[]=product:cowork&filter[]=user_id:{id}
```

This returns usage in `chat` or `cowork`, limited to that user. The supported dimensions are `connector_name`, `product`, `rbac_group_id` and `user_id`, where `user_id` takes a tagged `user_...` id as emitted in responses. An unsupported dimension returns 400, and a request can have at most 100 entries. The endpoint requires a Claude Enterprise plan and an API key with the `read:analytics` scope.